**Writing the system prompt for an agent that delegates to itself**

Delegation tools arrive automatically once a Claude Managed Agents (beta) agent has a `multiagent` block, but the coordinator chooses when to use them. The `system` prompt is where a developer guides that choice.

The recommended starting configuration is a roster whose single entry is `{"type": "self"}`, adopted before any cheaper worker is added. In that setup the coordinator has two ways to spread out work, and the prompt can address both.

**Copies of the agent.** A copy runs in its own thread with a fresh context window. It shares the coordinator's model, system prompt and tools, but it cannot pass work along to further agents. The coordinator gathers what each copy reports and combines it. One instruction that describes this:

> When a request splits into independent sub-questions, delegate each to a copy of yourself, one self-contained task per copy, then verify and combine their reports.

**Workflow runs.** The basic setup leaves dynamic workflows on with `"workflows": {"type": "enabled"}`. A workflow run handles jobs with many pieces, such as hundreds of documents, better than a roster does. Because the option is live, the prompt should also name the trigger:

> When a request needs dozens of sources read, start a workflow run that reads them in parallel and combines the findings.

One exception changes the second half. An agent that answers questions one at a time may still delegate a single question's reading to copies of itself, but it sets `workflows: {"type": "disabled"}` and drops the workflow sentence from its prompt. Only a question that spans hundreds of documents keeps workflows on in that case.